Launch is a day away for a veterinary clinic's reminder-message writer on Azure Container Apps, and its developer wants proof that calling Claude without a stored API key works. The app uses Workload Identity Federation (WIF), which trades a Microsoft Entra managed identity token for a short-lived Anthropic access token. The check is to run the exchange from the Azure resource itself. Success at `POST /v1/oauth/token` is a `200` whose `access_token` begins with `sk-ant-oat01-` and whose `expires_in` is counted in seconds. The Python SDK performs that exchange in the code below, where `<APP_ID>` is the client ID of the app registration representing the Claude API audience.

```python
import os

import anthropic
import requests
from anthropic import WorkloadIdentityCredentials


def fetch_entra_token() -> str:
    response = requests.get(
        os.environ["IDENTITY_ENDPOINT"],
        headers={"X-IDENTITY-HEADER": os.environ["IDENTITY_HEADER"]},
        params={"api-version": "2019-08-01", "resource": "api://<APP_ID>"},
        timeout=5,
    )
    response.raise_for_status()
    return response.json()["access_token"]


client = anthropic.Anthropic(
    credentials=WorkloadIdentityCredentials(
        identity_token_provider=fetch_entra_token,
        federation_rule_id=os.environ["ANTHROPIC_FEDERATION_RULE_ID"],
        organization_id=os.environ["ANTHROPIC_ORGANIZATION_ID"],
        service_account_id=os.environ["ANTHROPIC_SERVICE_ACCOUNT_ID"],
        workspace_id=os.environ.get("ANTHROPIC_WORKSPACE_ID"),
    ),
)

message = client.messages.create(
    model="claude-opus-5-6",
    max_tokens=1024,
    messages=[{"role": "user", "content": "Hello from Azure"}],
)
```